**Capturing the Claude Code CLI's real stderr in Python**

To find out what the Claude Code CLI printed to stderr before a failed exit, a Python application supplies its own callback to the Claude Agent SDK and logs whatever arrives:

```python
def log_stderr(output):
    print(output)

options = ClaudeAgentOptions(stderr=log_stderr)
```

The callback is needed because the exception won't hold that output. Both the message and the `stderr` attribute of a `ProcessError` carry a fixed placeholder, shown in the message as `Error output: Check stderr output for details`.